**Code review question: our Python always-on worker for self-hosted Claude Managed Agents passes `environment_key` in two places. Copy-paste mistake?**

It's the intended pattern. A self-hosted worker (beta) authenticates with the environment key, and the always-on Python setup supplies that one value twice: as `auth_token` when building the `AsyncAnthropic` client, and as `environment_key` when building `EnvironmentWorker`, the class from `anthropic.lib.environments` that polls the queue. The key is read from `ANTHROPIC_ENVIRONMENT_KEY`, and the environment's ID from `ANTHROPIC_ENVIRONMENT_ID`.

```python
environment_key = os.environ["ANTHROPIC_ENVIRONMENT_KEY"]
environment_id = os.environ["ANTHROPIC_ENVIRONMENT_ID"]
async with AsyncAnthropic(auth_token=environment_key) as client:
    worker = EnvironmentWorker(
        client,
        environment_id=environment_id,
        environment_key=environment_key,
        workdir="/workspace",
    )
```

Both arguments take the same string, so there is only one secret to export for this worker.